Getting React to run inside Vite with hot module replacement (HMR) and some ESLint rules, in a minimal setup, is the stated purpose of one template in Anthropic's Long-Horizon Coding Agent Demo. That project was made for the AWS re:Invent 2025 demo and has since been archived, so it receives no updates, bug fixes or security patches. The template combines React, TypeScript and Vite, and it sits in the `frontend-scaffold-template` directory of anthropics/riv2025-long-horizon-coding-agent-demo.